The `sshHostAllowlist` key in Claude Code's managed settings governs which hosts Claude Desktop connects to for SSH sessions, which run Claude Code on a remote machine. It does not govern network egress, meaning outbound network traffic. An organization that needs a hard boundary pairs the allowlist with its own network or zero-trust controls instead of relying on the key alone.